The competitive-analysis skill in Anthropic's anthropics/financial-services repository sorts its deck-building rules into "Always" and "Case-by-case." Claude must always keep exact titles and section names the user specifies, deliver a chart when asked for a chart and a table when asked for a table, include every competitor or data point listed, use exact values when given, fit titles without overflow and avoid overlapping elements. Creative titles, visualization type, number of competitors and rounding are judgment calls when the user hasn't specified them. The number of competitor categories and the dimensions to compare are also decided case by case.